**A worker that hangs on follow-up questions**

An insurance-quote assistant on a self-hosted Claude Managed Agents server usually writes a comparison document. Its background worker loops until the server reports that the files are ready. When a user only asks a clarifying question, the worker never exits.

The worker is waiting for `session.files_synced`, a preview event that needs the `self-hosted-files-2026-12-09` beta and marks the end of copying a turn's outputs. If a turn changed no outputs, the server never sends it. The wait therefore needs a bound, such as 5 minutes, which could be 60 checks at 5-second intervals.

Hitting the bound is ambiguous. The turn may have changed nothing, or the server may still be copying. Deleting a session deletes its outputs, so after a timeout the worker should confirm that it holds every expected file before it deletes the session.